**I added the Financial Services marketplace in Claude, so the plugins are all installed now, right?**

Not yet. Adding the marketplace only makes Anthropic's financial services plugins available, and you still add the ones you want. In Claude, open the Plugins page and find the financial services plugins. Select the financial analysis plugin, then select **Add**. Start with that one because it is the core plugin, providing the shared tools and data connectors that all the other plugins use.

Next, add whichever additional plugins match your workflow, such as private equity or investment banking, in the same way. If a plugin has connectors, connect them when Claude asks. Connectors for third-party data providers may need a separate subscription or API key. After a plugin is added, it activates automatically.